**My key has `write:claude_tag`, so I can modify any Bundle's contents, yes?**

Not all of them. The scope allows changes in general, but some Bundles can't be changed through the Claude Tag API, which is in beta for Claude Enterprise organizations only. Edit the contents of those Bundles in claude.ai.

A Bundle is a named set of access with optional instructions for Claude. For Bundles that the API can change, the editable parts include instructions, GitHub repositories, plugins, credentials for outside services, and allowed and blocked domains. The Claude Tag Bundle rules and limits identify the Bundles that you can't change, so check them before you automate edits across your whole list and plan a manual step for the exceptions.